`user.interrupt` produces one of several outcomes in Claude Managed Agents (beta), set by the state of its target. For a child thread blocked on `requires_action`, each pending tool call is closed with an error result. For a thread idle with `end_turn` or `budget_reached`, nothing happens. For a terminated thread, the request returns a 400. Two cases sit outside this list: threads of a dynamic workflow run follow the workflow interrupt rules, and an idle session on a self-hosted environment whose worker failed its claimed work item gets that work re-queued.